A freelance developer is moving a travel agency's backend from raw `fetch` calls against `/v1/sessions` to typed calls. He needs to open a new one, reload it, change it and show a table of them all, and he guesses that the table's type follows the naming of other lists.

The Anthropic TypeScript SDK puts these operations in the beta namespace `client.beta.sessions`:

```ts
client.beta.sessions.create({ ...params });              // POST /v1/sessions
client.beta.sessions.retrieve(sessionID, { ...params }); // GET /v1/sessions/{session_id}
client.beta.sessions.update(sessionID, { ...params });   // POST /v1/sessions/{session_id}
client.beta.sessions.list({ ...params });                // GET /v1/sessions
```

`create`, `retrieve` and `update` each return a `BetaManagedAgentsSession`. The list type has an extra word in its name: `list` returns `BetaManagedAgentsSessionsBidirectionalPageCursor`. The session ID is the first argument of `retrieve` and `update`, and `update` is sent as a POST.